**Q: How do I stop the Claude Security GitHub Action from reading our `secrets` folder? The deny rule is in our Claude Code settings.**

A rule in the repository's Claude Code settings has no effect here, because a scan by the Claude Security GitHub Action does not load those settings. To keep a deny rule, pass it in `claude_args`, the input whose arguments are added to Claude Code after the action's own:

```yaml
claude_args: --disallowedTools "Read(./secrets/**)"
```

Do not count on this as full protection. A `Read` rule does not stop every shell command, so the folder's contents may still be reachable despite the rule. Anthropic's advice for this reason is to keep secrets out of the repository rather than depend on the deny rule.